**`content` of a system message in `@anthropic-ai/sdk` v1**

A system message's `content` in the Anthropic TypeScript SDK v1 is a string or text blocks, with `tool_addition` and `tool_removal` blocks also allowed in `beta`. An image block there no longer compiles. In `beta`, the system type alone has `clear_at` and `output_config`, and its `content` is optional. The message change is limited to types, and a literal that names its role type-checks as before:

```typescript
{ role: "user", content: "Hello, Claude" }
```